**Briefing: Results Reported for Kodif's Clients**

*Subject.* Kodif, a support automation platform whose founder was previously an engineering leader at Uber, powers its AI agents with Claude in Amazon Bedrock. Anthropic's case study of the company says these agents automate up to 90% of support tickets, with the goal of making support a producer of revenue and business intelligence rather than a cost center.

*Automation figures.* All numbers below come from Anthropic's case study.

- Trust Wallet: 90% of crypto support tickets automated.
- Halo Collar: 75% of tickets automated.
- Diverse client implementations: 65-75% automation.
- Dollar Shave Club: two figures appear. The summary list says 65% of support tickets, and the results discussion later says 75%.

*Caution on Dollar Shave Club.* Because the case study gives both 65% and 75%, anyone citing this client should report both numbers instead of picking one.

*Revenue finding.* Fellow implemented Kodif's AI-powered cancellation flow and found that revenue went up. Customers who began a cancellation often realized that they had forgotten to add items to their order. Modifying the order was easy, which encouraged them to add products instead of canceling, and overall order values rose. The case study gives no number for the size of this increase.

*Reading the two kinds of result.* The percentages describe the share of tickets that were automated. The Fellow example supports a separate claim, which is that a support interaction can become a revenue opportunity.